A codebase that calls both the Messages API and Claude Managed Agents needs a separate refusal test for each. A single string comparison covers Messages responses, where the field to read is `stop_reason`. Agent turns call for two nested lookups, `stop_reason.type` and `stop_details.type`, and a match on either is sufficient. In JavaScript:

```javascript
// Messages API
const messageRefused = (stop_reason) => stop_reason === "refusal";

// Claude Managed Agents (stop_details is null when the turn wasn't refused)
const turnRefused = (stop_reason, stop_details) =>
  stop_reason.type === "refusal" || stop_details?.type === "refusal";
```